The owner of a homework-tutoring product hires a freelancer to tune an agent built on Claude Managed Agents. She gives him a reduced role, sees that he can't open sessions in the Claude Console, and concludes that session content is locked away from him.

That conclusion is wrong. The role is Workspace Limited Developer, which a member can hold in a Claude Platform workspace. Its restrictions, such as not opening sessions or memory stores, apply only to the Console's interface. They help keep members from seeing session content by accident, and they aren't a security control.

With an API key or with `ant auth login`, a Workspace Limited Developer has the same access as a Workspace Developer, and the role can create and manage API keys. She can use it to prevent stray clicks, but she should assign it only to someone she would trust with Workspace Developer access through the API.